A reviewer who wants Claude to alter one element of a design, such as a headline, can attach the request to that element. In Claude Design this is done with the Comment button: select it, pick the spot on the design, describe the change and post. The Send to Claude box has to be checked before posting. Should a comment get no response from Claude, the fallback is to copy its text into the chat that created the design.